A warehouse inventory tool is written in a language that has no Anthropic SDK, so it posts raw HTTP requests to the Claude API. Its maintainer keeps a hand-edited file of backup models for declined requests and is tired of revising it.

Server-side fallback, a beta feature of the Messages API that retries a refused request on another model in the same call, matches this case twice over. It fits developers who call the API over HTTP or from a language with no SDK, and those who don't want to keep a list of fallback models up to date. It also fits anyone who wants an answer from one request even when the first model declines, or who has tested a specific model and wants it to take over.

The maintainer sets `fallbacks` to `"default"`, or lists tested models there, and sends the beta `server-side-fallback-2026-07-01` with each request.